**Q: Context editing fires constantly in my Claude API agent and removes only a sliver each time. Can I make it skip the tiny clears?**

A: Yes, with `clear_at_least`. Context editing clears old tool uses or thinking to free space in the context window, and each pass rewrites the cached conversation, which means paying for a cache write. `clear_at_least` sets the minimum a clear must remove. Any clear that would remove less is skipped, so one happens only when it removes enough to be worth that write. Raise the trigger as well, high enough that clears stay infrequent. The goal is a few large batches over the session instead of a small clear on every turn.